A consultant is writing a presentation on how a logistics firm could move its paper processes to digital systems. She is weighing visual styles and wonders whether a bold, high-contrast one suits this subject.

The Tech Innovation theme in the theme-factory skill, found in Anthropic's anthropics/skills repository on GitHub, answers with a "Best Used For" list. It names five things: tech startups, software launches, innovation showcases, AI/ML presentations and digital transformation content. AI/ML stands for artificial intelligence and machine learning.

Her talk is digital transformation content, so it falls under the last item on that list, and she picks the theme. The same check works for other projects: open `skills/theme-factory/themes/tech-innovation.md` and compare the planned material with those five uses.